Trace a short-lived access token backward from the model gateway that receives it. A self-hosted Claude Managed Agents server got the token from your OAuth token endpoint, set in `inference.credentials.exchange.token_url`, in return for an assertion. That assertion is a signed statement, typically a JWT, and it came from an HTTP callback that you wrote yourself and listed in `inference.credentials.assertion.url`. The whole chain is enabled by `supplier: oauth_exchange`.